**Deciding when the automatic summary happens**

Response quality degrades as a conversation grows, so a developer may want Claude's context summarized sooner than the Messages API default of 150,000 input tokens. Threshold compaction, in beta under the `compact-2026-01-12` header, lets each request state its own threshold as a number of input tokens, such as 100,000. That number goes in the `compact_20260112` edit, in the field called `trigger`, as this Python edit shows.

```python
{
    "type": "compact_20260112",
    "trigger": {"type": "input_tokens", "value": 100000},
}
```